`memberJobChangedAt` is the filter the Common Room `watchlist` skill uses to find champions or buyers who left or joined a new company, looking back 90 days. It is applied to the champion set, selected by its tag with `memberLabelId` or, for a contact segment that isn't defined by current company, with `memberSegmentId`. The query must request `currentCompany`, `previousCompany` and `jobChangeDate` in properties, as they aren't returned by default. The skill never scopes it by the watched accounts, because a contact who left no longer matches their old company. With no champion set, departures can't be found, and Claude is told to say so.